**`screenshot` and `cursor_position` in a Python computer driver**

`screenshot` and `cursor_position` are methods on a subclass of `BetaAbstractComputerToolset20260801`, the beta computer toolset in the Claude Python SDK. Like every tool method, they take `self`, a `BetaToolsetCallContext`, and an input whose type comes from `anthropic.types.beta`. `screenshot` returns a `BetaScreenshotResult` holding a base64 PNG, and Claude's coordinates are pixel positions in that image. `cursor_position` returns a `BetaComputerCursorPositionResult`. `self.display` is your own desktop wrapper.

```python
def screenshot(
    self, context: BetaToolsetCallContext, input: BetaComputerScreenshotInput
) -> BetaScreenshotResult:
    data = self.display.png_base64()
    return BetaScreenshotResult(data=data, media_type="image/png")

def cursor_position(
    self, context: BetaToolsetCallContext, input: BetaComputerCursorPositionInput
) -> BetaComputerCursorPositionResult:
    x, y = self.display.cursor()
    return BetaComputerCursorPositionResult(x=x, y=y)
```